`ttl: "1h"` is a key inside the `cache_control` hash in the Anthropic Ruby SDK. It asks the Claude API for a prompt cache entry with a time to live (TTL) of one hour. The `type` remains `"ephemeral"`, and `ttl` sits next to it in the same hash, with the duration written as the string `"1h"`.

```ruby
system_: [
  {
    type: "text",
    text: long_system_prompt,
    cache_control: { type: "ephemeral", ttl: "1h" }
  }
]
```